**Could a teammate check this pick from the files?**

A teammate who never saw the conversation should be able to confirm why one variant of a Claude-powered app was recommended over the others. Chat messages do not count as evidence in eval hill-climbing. A metric that sways the decision has to be present in three places beforehand: the rows, the status table and the report. What the teammate opens is the flow directory of the `/claude-api hillclimb` run, which contains `report.html`, `narrative.md` and the `vN/` files.